**Overstappen.nl: a Dutch energy comparison plugin in the Claude marketplace**

Overstappen.nl is a plugin listed in the Claude marketplace. Its subject is Dutch energy contracts, and its listing, written in Dutch, says that it helps users compare those contracts directly in their chat. The tagline on the listing reads "Vergelijk en bespaar op je vaste lasten", which translates as "compare and save on your fixed costs".

The listing describes two kinds of request that a user can make. A person can ask for the cheapest energy supplier for their own consumption, meaning the amount of energy that they use. Alternatively, a person can get personal switching advice, which is guidance about moving from one energy supplier to another. The listing says that both happen without leaving the chat.

Under the heading "Belangrijkste functies" (key features), Overstappen.nl names three capabilities. The first is comparing energy rates, covering both electricity and gas, from major Dutch suppliers. The second is receiving tailored recommendations, which are based on the user's consumption or needs. The third is viewing interactive comparison widgets, which appear directly in the chat.

These descriptions share one theme, which is that the comparison takes place inside the conversation. The phrase "rechtstreeks in je chat" (directly in your chat) appears in the opening description, "zonder de chat te verlaten" (without leaving the chat) closes the sentence about requests, and "direct in de chat" describes where the widgets are shown.